A repeat scan of unchanged code can still surface new vulnerabilities, because models are stochastic (their output varies between runs) and a large codebase can hide a long tail of bugs. Counts are typically highest on the first pass and then tend to fall, while the remaining issues are often more complex because the easy ones have already been fixed. Zero new findings should therefore not be expected on any given run, according to Anthropic's guide on Claude Opus, "Using LLMs to secure source code", published May 27, 2026.